# Change review: shrinking the groups claim for the Claude apps gateway

**Proposed change.** "Developers in many groups get `431` from the Claude apps gateway after they sign in with Claude Code. Configure the identity provider (IdP) to emit only the groups listed in `oidc.allowed_groups`."

**Comment 1: trimming groups comes last.** The status means that request headers exceeded the gateway's limit. That limit is 256 KiB in total unless `limits.max_request_header_bytes` sets another one, and it is only 16 KiB on gateways before v2.1.284. Please state the version we run and whether that key is in `gateway.yaml`. An older gateway calls for an upgrade. A configured key calls for a higher value or removal. Reducing groups at the IdP is right when neither case applies, or when `431` continues afterward.

**Comment 2: the keep-list is incomplete.** `oidc.allowed_groups` only settles who may sign in. Five more settings name groups, and the claim has to retain those as well:

- Admin API access with a gateway session depends on `admin.admin_groups`.
- Policy selection for each developer depends on `match.groups` in `managed.policies`.
- Routing depends on the `groups` list on an upstream, which determines the upstreams that serve a developer.
- Group spend limits depend on `rbac_group` spend caps.
- Spend logging depends on `attributionProject` in Claude Code settings, which names the group that each developer's spend is logged under.

**Verdict: changes requested.** Resubmit with the gateway version, the state of `limits.max_request_header_bytes`, and a filter that covers the groups from all six settings.